`allowedHttpHookUrls`, `sandbox.excludedCommands`, and `sandbox.filesystem.allowWrite` are Claude Code list settings that merge across scopes, so they also take entries from a developer's own settings. The HIPAA settings example README says to treat the managed values of these lists as defaults. For hooks, `allowManagedHooksOnly` is what decides which ones run. For file writes, a developer who widens `allowWrite` to their home directory lets a sandboxed command write shell startup files.